**I've done paid campaigns for years, and resizing one creative for every placement eats my afternoons. Does the ZSky plugin for Claude help with that, or does it only output one size at a time?**

It is meant to cover the whole set. ZSky's listing on the Claude marketplace says the plugin can take one image and export it as a matched ad set in every placement size, with your copy and your logo. The image, the copy and the logo come from you. ZSky works on files you provide, and by the listing's account it generates no images, video or audio and writes no prompts.